Devon is writing a small cleanup script for a logistics firm and is unsure how to tell the server which file to remove. His first draft tries to pass the file's name, "routes-final.pdf", in a request body.

The Compliance API's Delete file endpoint in the Claude API identifies its target through the URL. It has exactly one path parameter, `claude_file_id`, a string that holds the file's tagged ID. A tagged ID looks like `claude_file_abc123`. Devon substitutes that value for the placeholder in `DELETE /v1/compliance/apps/chats/files/{claude_file_id}`, which gives:

```
DELETE /v1/compliance/apps/chats/files/claude_file_abc123
```

Since the deletion is permanent and cannot be reversed, his script should verify each ID before putting it into the path.